A product manager named Grace understands each Claude Platform tool on its own but cannot picture how they would carry one job from incoming paperwork to saved receipt. She asks for a worked case to show her team.

Anthropic offered an illustrative example: a claims agent. First, it reads the intake document from the Files API, the storage for documents an agent reads and writes. Next, it follows a skill, a folder of instructions, scripts, and templates, that encodes the team's filing procedure. It then completes the submission in an insurer's web portal with the browser use tool, which reads page structure alongside a screenshot. Finally, it saves the confirmation back as a file. Anthropic added that code execution and web search, which were already generally available, fit into the same loop.